**Q: As an analyst, my real question is knock-on effects. Can Claude trace what a disappointing trial result does to a biotech's finances?**

Yes. Claude Opus 5.5 holds both the science and the financials in context at once, so it can reason through multi-step problems where a change in one domain cascades into another. After the first memo, send a follow-up such as:

```
Model what happens if Phase III misses the superiority endpoint by a narrow margin. Walk through the decision tree: does management pivot to non-inferiority? How does that cascade through the timeline, cash runway, and valuation?
```

A superiority design requires wider margins than a non-inferiority one, and a pivot to non-inferiority is the branch this prompt explores. The projections reflect the documents and assumptions you supplied and may not match actual outcomes.